**The `ant` CLI on Windows through WSL**

Windows Subsystem for Linux (WSL) is a place where Windows users can install `ant`, Anthropic's CLI for the Claude API. Inside WSL, run the curl install command:

```bash
curl -fsSL https://platform.claude.com/install/ant.sh | sh
```

One condition follows from signing in there. If you sign in with the CLI inside WSL, run your code inside WSL as well, so that the code finds your sign-in.